An outside counsel running a deal wants the client's procurement team working from the same tracker as her associates, and she asks whether such a tool can be opened to people beyond the firm. Artifacts in Claude for Legal, the interactive trackers and dashboards that Anthropic introduced for legal work on October 28, 2026, support collaboration both inside and outside an organization. A legal team can work on one with colleagues elsewhere in the business or with clients and partners. Access is governed by sharing settings, which Anthropic says ensure privacy and support ethical walls between teams, the separations that keep one group's work away from another group.